**Ultracode toggle in Claude Code's `/effort`**

Ultracode became its own toggle inside Claude Code's `/effort` command in version 2.1.284 (September 28, 2026). It could be switched by pressing Tab in `/effort` or by running the command directly:

```
/effort ultracode [on|off]
```

From that version on, Ultracode no longer forced the xhigh effort level and stayed on at any effort level. The VS Code extension gained a matching Ultracode on/off switch under its Effort slider, which replaced the slider's Ultracode stop.